**Plugin components in Claude Code**

Components are the parts a Claude Code plugin is built from, such as skills, commands, agents, hooks, MCP servers and LSP servers. Each kind has a default location in the plugin, for example `skills/` for skills or `.mcp.json` for MCP servers. None of these kinds is required. The author picks the ones the plugin needs and leaves out the rest, so a plugin does not have to contain a skill, an agent or any other particular component type.